**Claude Duet and the proactive agent**

Claude Duet is an app in which Claude acts as a proactive agent. Anthropic announced it in the Claude changelog on October 21, 2026, as a research preview, and the entry carried the label Beta.

Anthropic describes Claude's role in Duet through four behaviors:

1. Claude brings the user what needs their attention.
2. Claude does the tasks that the user hands it.
3. Claude keeps going after the user steps away.
4. Claude can take action in the apps that the user has connected.

The first and second behaviors run in opposite directions. In one, Claude raises something with the user, and in the other the user passes work to Claude. The fourth behavior concerns where Claude can act, and it is tied to the apps the user has connected.

The third behavior concerns time, and it fits with a piece of Duet's setup. Claude Duet has a virtual machine, meaning a computer run in software, and that machine has its own browser. Anthropic states the consequence directly: "your laptop or phone doesn't have to be on." A user can therefore step away from a task and also switch off the device, since the virtual machine and its browser belong to Duet.